**Q: My refactor of the single-agent-loop-kit support-desk example doesn't match the single_loop/ folder. Does that mean I got it wrong?**

Not necessarily. In anthropics/single-agent-loop-kit, the `single_loop/` directory holds the support-desk agent rebuilt as a single loop, and the example's answer key describes it as one end state that follows the key. It adds: "Yours can differ and still be right if the eval holds."

The test is therefore the eval result, not similarity to the folder. For this example, the key recommends `evals/golden.jsonl` as the main metric, since it grades task completion end to end. If that eval holds on your version, a structure that differs from `single_loop/` can still be a correct outcome.